The question of which system to modernize first gets a 2–3 sentence answer, with reasons, at the end of a portfolio sweep. Supporting it is a table with a row per system and ten columns: System, Lang, KSLOC, Files, Complexity per KSLOC, Most complex file, Dep Freshness, Doc Coverage %, Complexity index and Risk, the index and Risk cells shaded green to red. Claude Code's code-modernization plugin produces this page through `modernize-assess --portfolio <parent-dir>` and saves it as `analysis/portfolio.html`.